**What `timeout=(5, 60)` and `httpx.Timeout(120)` limit**

`timeout=(5, 60)` in `requests` and `httpx.Timeout(120)` in `httpx` act as per-chunk read timeouts. The timer restarts each time a byte arrives, so neither setting bounds the total duration of a call. In a hand-rolled Python loop that polls Claude Managed Agents session events, a response that keeps trickling in can therefore block forever even with one of these timeouts set.